**Q: Can Claude pass a message from one of my projects to another in Claude Desktop? My company has a third-party setup.**

It can, if your administrator has enabled it. Claude Desktop v20.24353.0 (2027-01-05) added the third-party (3P) setting `projectMessagingEnabled`, which is off by default. Three conditions have to be met: `projectMessagingEnabled` is on, `projectCoordinatorEnabled` is also on, and you, the user, allow it. Claude can then send messages between your own projects.

Turning on `projectMessagingEnabled` by itself isn't enough, so ask your administrator to check both settings. Administrators were told with that release to update Linux devices before deploying any new setting.